People using a spreadsheet add-in ask Claude Fable 5.2 to write and explain formulas, and they complain about the wait after each question. The add-in runs at `high`, the default `effort` level for this model on the Claude API. Effort determines how much the model thinks and how much time and how many tokens a turn consumes.

The trade-off between the two middle levels is real in both directions. Stepping from `medium` to `high` raised scores on most of the coding and knowledge-work evaluations that Anthropic tracks. The same step uses more tokens, and turns at `high` take noticeably longer to finish.

To settle it, run the add-in's own formula tests at both levels. If the results hold at `medium`, switch to `medium`. Keep `high` for any request type whose scores fall at the lower level.